The C# type `BetaManagedAgentsCustomToolParams` describes a custom tool for an agent in Claude Managed Agents (beta), and it has a `PermissionPolicy` property of its own. Left unset, that property means calls to the tool run with no approval step. Setting it on the tool itself is what brings approval into play. A developer adding, say, a custom tool that deploys a build should set `PermissionPolicy` on that tool's parameters if its calls are meant to be checked first.